Passing OpenTelemetry baggage along with API requests became possible in the Anthropic CLI (`ant`) on 2026-11-10, with version 2.9.0. The value traveled in the `baggage` request header, under the condition that tracing was on. The mechanism mirrored how requests continued a trace given in the `TRACEPARENT` variable. The CLI took the header's value from the environment variable named `BAGGAGE`.